Reviewing, editing and circulating board minutes remain the attorney's tasks, carried out through the attorney's own process. The draft has to pass attorney review before it goes to anyone for circulation. Finalizing the minutes and distributing them are therefore both outside the scope of the board-minutes skill, the minutes-drafting skill in Anthropic's corporate-legal plugin (GitHub repository anthropics/claude-for-legal).